Claude Code is installed, the prompt is blinking, and a backend developer can't think of what to type. Meanwhile, a test in her repository has been failing at random for weeks, and everyone just reruns the pipeline until it passes.

That neglected test is the right place to start. A good first task for someone new to Claude Code, Anthropic's AI coding agent, is a bug they have been avoiding because it's tedious. The suggested prompt is "the test in [file] is flaky — figure out why," with the placeholder swapped for a real file:

```
the test in auth_test.go is flaky — figure out why
```

Claude Code is an agent that reads files and runs commands, so it can work through the investigation itself, asking permission before shell commands or edits.